# Version questions: scheduled tasks and reminders in Claude Desktop on 3P

Several behaviors of Claude Desktop on third-party (3P) depend on the installed release. A scheduled task is a prompt saved with a schedule. A reminder is a follow-up that Claude sets for a later time.

**Our devices run a release older than 19.56994.0. Which permission mode do new scheduled tasks get?**
In the Claude tab, all of them start in **Manual**.

**Will updating move our current tasks to Auto?**
No. A task that already exists keeps its mode through an update.

**A user chose Auto for their last session. Does the next scheduled task inherit it?**
No. The mode last picked for a session doesn't carry over to a new task.

**Which release lets users silence only scheduled task alerts?**
Version 20.10192.0 or later has a **Scheduled tasks** switch in **Settings** under **Notifications**. In the same versions, a finished run's notification can carry a line from Claude about what it found.

**From which release can Claude remind a user of something?**
From 20.12914.0, in a task in the Claude tab. The user can ask to be reminded or ask Claude to check on something later, and Claude can set a reminder for itself, such as one to revisit work that's under way. When the time comes, the app sends the reminder into that same task, and Claude resumes there whether or not the user is present.

**Do reminders work outside Claude tab tasks?**
With 20.24353.0 or later, yes: Claude can also set them in chats and during a scheduled task's run.